Marcus pays the API bill for a small engineering team. Many developers can push branches to the repository, and before an automated reviewer goes live he asks who could end up spending through the stored key.

The README of `pr-review-crew`, the pull request review crew in the anthropics/claude-quickstarts repository, warns about exactly this. The crew's CI workflow, `ci/review.yml`, is set up with the key stored as the secret `ANTHROPIC_API_KEY`. Anyone who can push a branch can edit that workflow in their own pull request.

The README gives two remedies, and either one meets its advice. Marcus can keep the key in an environment with required reviewers, or he can use a key with a low spend limit. The group to think about is everyone with permission to push a branch, since each of them can change the workflow.